A small product team runs a tutoring app on Android phones, iPhones and Macs, and a colleague is prototyping a version in Unreal. They want learners to get the same built-in Zoom meeting everywhere, and they worry that four codebases will end up behaving four different ways.

The partner-built Zoom plugin for Claude, kept in the GitHub repository anthropics/knowledge-work-plugins, has a use case for this called "Native Meeting SDK Multi-Platform Delivery". It is a flow for delivering the same embedded meeting product capability across multiple native stacks: Android, iOS, macOS and Unreal. Its aim is to keep both behavior and auth patterns consistent from one platform to the next. The use case lives in the plugin at `skills/general/use-cases/native-meeting-sdk-multi-platform.md` and lays out when to use it, a chain of skills, and a five-step typical flow.